The five anchors are the tabs on which the join in the claude-for-manufacturing plugin's consolidated dataset hangs. `parts` has one row per part, keyed on part number, with description, standard cost and UOM (unit of measure). `production_work_orders` is keyed on production work order number. `sales_orders` has one row per sales order line, keyed on sales order number, with customer, part, qty, promised date and price. `lots` has one row per lot or batch, keyed on lot number. `assets` has one row per machine, keyed on asset ID, with location. All other inputs are entities with their own tabs.